Five answers are collected together so that a quick trademark triage isn't dragged out. They cover the mark's exact spelling, stylization and form (word mark, logo or both), what is sold under it, its Nice classes, its jurisdictions, and its look in market: taglines, adjacent product names, trade dress, design elements. A user who doesn't know the classes gets likely ones proposed for confirmation before the search. Jurisdiction can be US, EU, UK, Madrid or specific countries, and an unstated one falls back to the practice profile's `Registered in` entry. This one-time batch is the intake step of `/ip-legal:clearance` in Anthropic's claude-for-legal repository.